**Building a form for Claude Tag `oauth2_jwt_bearer` credentials. What ranges do the lifetime and the text settings accept? Is 0 valid for "no expiry"?**

Zero is refused. In the Claude Tag API (beta, Claude Enterprise organizations only), `jwt_lifetime_seconds`, which sets how long the JSON Web Token that Claude Tag signs stays valid, must be an integer in the range 1–3,600. It's optional and defaults to 300.

The text settings `token_endpoint`, `issuer`, `audience`, `subject` and `scope` are each limited to 4,096 bytes. That is a per-field limit counted in bytes, so a long `scope` string doesn't reduce the room for `issuer`. Any value outside these limits makes the request return `400` with no error code, so validate in the form.